The MCP Enterprise Interest Group (Enterprise IG), a community group of the Model Context Protocol, does not write or own SEPs, the proposals for changing the MCP specification. Its outputs are problem statements, use cases and recommendations that describe gaps enterprises meet when deploying MCP in production. Turning those gaps into concrete specification changes is the job of the appropriate Working Groups, which receive the Enterprise IG's input.